**`CLAUDE_CODE_EXTRA_BODY` thinking values and Sonnet 5.6**

`CLAUDE_CODE_EXTRA_BODY` causes an error with Sonnet 5.6 if it sets thinking to `disabled` or `between_tools`. Claude Code 2.1.354, released December 21, 2026, marked this as a breaking change to the model name `sonnet`. There are two fixes. One is to drop the thinking setting from the variable. The other is to pin Sonnet 5.5, which accepts `between_tools`.